To give each generative artwork its own character inside a consistent interface, Claude swaps in a new p5.js algorithm, new parameter definitions and new UI controls for the Parameters area of the sidebar. It leaves alone the action buttons, the seed controls, the Anthropic colors and fonts, the way the sidebar is organized and the overall layout. These keep-and-replace rules apply to `templates/viewer.html` under Anthropic's algorithmic-art skill, published in the anthropics/skills GitHub repository.